Claude, Anthropic's AI assistant, can build a personalized gift shopping list from a description of the people being shopped for. The user supplies each recipient's age, interests, habits and constraints, for example a 67-year-old father who likes golf and grilling and is "diabetic so no candy." Claude returns a list organized by recipient, with specific product suggestions, the reasoning behind each choice, and a store-run strategy that keeps the number of shopping trips to a minimum.